**Design note: why a breadth pass is allowed to break one-change-per-round**

When you hill-climb a Claude-powered app on an eval (run, read failures, change the codebase, rerun), the normal discipline is a single change each round, so that you know which change produced which effect. The breadth pass is a deliberate exception. It is a one-shot round in which minimal coverage for every uncovered dimension is drafted in parallel and then applied together. A dimension here is a slice of the eval, such as a language or a provider, and coverage means that the artifact being tuned contains something about it.

The need comes from how the serial loop chooses its target. Its analyzer names the behavior that most often costs the grade, which always points at the largest failure bucket. Buckets worth only a case or two sit at the back of that queue, and the loop does not get to them.

Three reasons make it acceptable to bundle the changes:

1. The dimensions are independent of one another.
2. The question being asked is about coverage, not attribution. You want the gaps filled, and you are not trying to credit a gain to one edit.
3. No single dimension would shift the score far enough to be measured alone, so a separate round for each would tell you nothing readable.

The exception has a narrow trigger. Failure categorization should show roughly a dozen dimensions, each behind no more than two failures, with none of them covered in the artifact. Under those conditions, one breadth round covers more ground than ten rounds of the serial loop would.